Fast Refresh for React in a Vite project can run on either Babel or SWC. The README in `frontend-scaffold-template`, part of the archived and unmaintained Anthropic repository anthropics/riv2025-long-horizon-coding-agent-demo, names one official plugin for each option and describes the pair as the two currently available. The SWC route goes through `@vitejs/plugin-react-swc`, and the Babel route goes through `@vitejs/plugin-react`.